**Exercise: port the web tool settings of a Go agent to Claude Managed Agents**

*Problem.* A Go service answers questions about a product's release history through a Messages API loop. Every request configures web search with `AllowedDomains`, `UserLocation` and `MaxUses`, and web fetch with `BlockedDomains`, `MaxContentTokens`, `Citations` and `CacheControl`. The requests also carry a system prompt and a model. The service is moving to Claude Managed Agents (beta). For each setting, say whether it survives and where it goes.

*Solution.*

1. Four settings survive: `AllowedDomains`, `BlockedDomains`, `MaxContentTokens` and `UserLocation`. In Python these are `allowed_domains`, `blocked_domains`, `max_content_tokens` and `user_location`.
2. Their location changes. They leave the individual request and are set once, on the `web_search` and `web_fetch` entries of the agent toolset's `Configs` array. C# shares that spelling with Go; the Python name is `configs`.
3. Three settings have no counterpart. `MaxUses`, `Citations` and `CacheControl` (`max_uses`, `citations` and `cache_control` in Python) are not available on the web tools in Managed Agents, so they drop out of the ported configuration.
4. The system prompt and the model are the same fields as before and move to the agent definition.

*Variation.* A Java or PHP version of the service would write the surviving fields in camelCase: `allowedDomains`, `blockedDomains`, `maxContentTokens` and `userLocation`.

*Follow-up.* Suppose the service also needs to give the agent a changelog as background. Injected context remains under the developer's control, along with custom tools, and it can be supplied through the system prompt, file resources or skills.